**Q: I'm reading through the types for the Managed Agents beta on Amazon Bedrock and found two very long names, one ending in `ThreadAgentEntry` and one ending in `ThreadAgent`. They look like the same thing to me. Am I right?**

You are. In Anthropic's beta Managed Agents API for Amazon Bedrock, the entry type is defined as equal to the agent type:

```
BetaManagedAgentsBedrockSessionThreadAgentEntry = BetaManagedAgentsBedrockSessionThreadAgent
```

The API reference describes `BetaManagedAgentsBedrockSessionThreadAgentEntry` as "The resolved agent a `session_thread` runs." A `session_thread` is a thread belonging to a session, so this type stands for the resolved agent that such a thread runs. Wherever you meet the name with the `Entry` suffix, you can read it as `BetaManagedAgentsBedrockSessionThreadAgent`.